**Who writes the polling loop for MCP events**

Application code that consumes polled MCP events only iterates over its subscription, for example with `async for event in sub:` in the illustrative Python SDK. The repeated requests happen in the background, where the client SDK keeps a separate loop for every subscription. The server recommends how often to ask, and the SDK follows that interval but never goes below a floor, which is configurable and defaults to 1000 ms. The method being called is `events/poll`, and this behavior is the poll mode described in the non-normative SDK guidance of SEP-3415 (Events extension, created 2026-10-05).